# What the Claude Code prompt library is for

Anthropic publishes a prompt library for Claude Code: a set of prompts ready to copy and paste, each tagged by task and by role. It serves two situations. One is exploring a way of working that you haven't tried yet, and the other is facing a task without knowing where to begin.

The entries were gathered from several Anthropic guides, among them Common workflows, Best practices, and How Anthropic teams use Claude Code. Selecting the title of a prompt reveals a **Why this works** explanation, which describes the pattern behind the wording so that you can write prompts of your own.

The prompts are starting points, not scripts. File names, numbers and similar details in them are examples, and you replace them with your own before sending anything to Claude Code.

Some entries are general enough to need little editing. This one helps you get oriented in a new repository:

```
give me an overview of this codebase: architecture, key directories, and how the pieces connect
```

Others carry details that only make sense once swapped. The question `where do we validate uploaded file types?` locates where something happens in the code, so the behavior it names should be the one you are looking for. Prompts with measurable or precise targets need your own figures and names:

```
optimize the search query to bring p95 latency from 2s down to under 500ms
```

```
the login button extends 20px beyond the card border on mobile. fix it.
```

```
port this Python module to Rust, keeping the same public API and test behavior
```

In the first, the 2s starting point and the 500ms goal stand in for your measurements. In the second, the element and the 20px overflow change to match your bug. In the third, the two languages are yours to choose.